Getting the frog character onto the ESP32 desk pet from Anthropic's claude-desktop-buddy repository takes either a USB flash or a drag and drop. Flashing over USB is done with this command:

```bash
python3 tools/flash_character.py characters/bufo
```

Alternatively, the character's folder can be dragged onto the Hardware Buddy window. Either route installs the example pack called bufo.